To measure whether trimming results changes answer quality, the developer of a pharmacy-chain store locator wants an A/B test: identical Messages API requests, one arm with results sifted by code, the other with raw results.

The switch is the `allowed_callers` field on Claude's web search tool, which sets where the search is called from. On `web_search_20260209` and later its default is `["code_execution_20260120"]`. Search then runs from inside code execution, enabling dynamic filtering, where Claude's own code strips irrelevant results before they reach the context window. The value `["direct"]` calls web search directly, with no filtering.

The Python tool definitions for the two arms:

```python
filtered = {"type": "web_search_20260318", "name": "web_search"}
unfiltered = {
    "type": "web_search_20260318",
    "name": "web_search",
    "allowed_callers": ["direct"],
}
```

The filtered arm needs a Claude 4.6 or later model such as `claude-opus-5-6`, or Claude Mythos Preview.